To record a change in the changelog of the Anthropic SDK for Rust, the author of a pull request creates a new file as part of the submission. The contributing guide illustrates this with a fix that closes a socket on timeout, described by a line like this one:

```
fix(client): close the socket on timeout
```

In that example the file is `.changelog/close-socket.md`, and such entries go in the `.changelog/` directory.